`session.outcome_evaluation_ended` fires in Claude Managed Agents when the outcome grader finishes one iteration, so it marks a single grading pass. `vault_credential.refresh_failed` fires when an MCP OAuth credential stored in a vault fails to refresh. The Python SDK handler below routes both webhook types; `log_iteration` and `alert_oncall` are your own functions.

```python
event = client.beta.webhooks.unwrap(raw_body, headers=headers)
data = event.data
match data.type:
    case "session.outcome_evaluation_ended":
        log_iteration(data.session_id)
    case "vault_credential.refresh_failed":
        alert_oncall(data.vault_credential_id)
```